**Confirming that an SSH host's own sandbox runs**

Silence from Claude Desktop doesn't show that a sandbox enabled by an SSH host's managed settings is working. Confirmation comes from having Claude run the two commands listed under "Check that sandboxing works". When the Claude Desktop policy has no sandbox, version 4.16336.0 or later shows the **Sandbox** row in `/status` only once it has reported a problem, and a repair has to be verified in a new session. A report reuses the message, `/status` value and event of a policy sandbox, and carries one of just two reasons: `unsupported` or `cannot_start`.